**One setting, two platforms, two locations**

An upgrade step that tells you to change a server setting of self-hosted Claude Managed Agents leads to a different place on each platform. First check whether the item is marked Kubernetes, because that label means a chart value, which doesn't belong among the server settings. If it is a true server setting, Docker Compose operators edit `compose.config.yaml`, and Kubernetes operators open the server values file and add it under `server.config`.